An engineering manager at an online furniture shop has two requests on his desk. A marketer wants to type a prompt and receive a finished promotional clip. A backend developer wants help adding automatic product imagery to the catalogue pipeline. He wonders whether one Claude marketplace plugin, Runway Dev, suits either person.

The listing names its audience directly: "developers integrating generative media into apps, products, tools and pipelines." Generative media here means video, images and audio produced by models through Runway's API. The backend developer matches that description, since a catalogue pipeline is one of the four kinds of destination named.

The marketer's request is a different matter. Runway Dev provides integration guidance and account-management tools, while media generation runs through the Runway API in an application. The manager therefore points the developer to the plugin, along with a Runway Dev account for access to project resources.